**I found `max_tokens: 0` in a teammate's Claude Messages API code. Typo? The response comes back empty.**

It's deliberate: that is how you pre-warm the prompt cache, meaning fill it ahead of real traffic. With `max_tokens: 0`, the API reads the prompt into the model, writes the cache at any `cache_control` breakpoint, and returns immediately without generating output. Expect an empty `content` array, `stop_reason: "max_tokens"`, and a fully populated `usage` block.

Such a request is rejected with an `invalid_request_error` if it sets `stream: true`, extended thinking (`thinking.type: "enabled"`), structured outputs (`output_config.format`), or a `tool_choice` of `{"type": "tool", ...}` or `{"type": "any"}`.